# How to fix attachment problems in Claude Desktop for Claude for Government

Attachment complaints from users of Claude Desktop connected to Claude for Government fall into two groups. Start by finding out whether the file failed to attach or whether it attached and Claude couldn't use it.

## The file won't attach

If the app says **Couldn't attach** and adds "files from this location are limited to 400MB", two conditions are both true: the file is larger than 400 MB, and it is stored in OneDrive or on a drive other than the computer's main one. Have the user copy it to a folder on the main drive that OneDrive doesn't sync (Downloads, for example) and attach that copy.

## The file attaches, but Claude can't work with it

In Chat, Claude may be unable to open an attached Word, Excel, or PowerPoint file, or to work with a very large PDF. There are three likely causes: the app is out of date, the **Advanced file analysis in Chat** setting isn't in effect for this user, or Claude Desktop can't start Claude's workspace on the device. Work through these steps:

1. Update Claude Desktop.
2. Ask a tenant administrator or organization owner to look up the user in **Compare config across levels** in the Claude for Government portal.
3. There, confirm that **Claude Desktop home** isn't set to **Chat only**.
4. Confirm that **Advanced file analysis in Chat** and **Shell commands** are both on.
5. On Windows, check that the user is running Claude Desktop installed from the `.msix` package, and that the device has the latest Windows update and meets the Cowork virtualization requirements.